**Isn't `bill_to: "user_profile"` enough to say who pays?**

*I figured the Claude API would infer the customer from `billing_policy`. My backend, authenticated as our service account, gets a 400 instead.*

That setting says a linked customer pays, but it doesn't say which one. In Claude Platform linked billing (beta on the Claude API), the customer is named by their user profile ID, which goes in the `anthropic-user-profile-id` request header. Setting `bill_to: "user_profile"` and leaving that header off produces 400 `user_profile_required`. Look up the ID of the user profile tied to that customer's Claude organization, put it in the header, and resend.

One case is exempt: a request authenticated with the customer's own access token doesn't need the header. Linked billing is prerelease, so parameters and behavior can change during the beta.